**Inventory manifests, tags and tiering: access held in reserve**

Reading inventory manifests, listing inventory reports, reading bucket tags, reading the Intelligent-Tiering configuration and describing the KMS key were calls Anthropic wasn't making when the Enterprise Frontier Safeguards (EFS) Amazon S3 Terraform setup file was written. The verify role has them anyway, so that starting to use them requires no update. Manifest reads cover just `manifest.json` and `manifest.checksum` beneath `inventory/` and `safeguards-data/inventory/`, and `kms:DescribeKey` is not tied to `kms:ViaService`. The statements are `ReadInventoryManifests`, `ListInventoryReports`, `ReadBucketTags`, `ReadIntelligentTieringConfiguration` and `DescribeBucketKey`.